A graduate student inherits her lab's chromatin accessibility project and wonders which pipeline release the lab's notes were written for, and what she must do before moving to a newer one. The lab uses the bio-research plugin from the GitHub repository anthropics/knowledge-work-plugins. Its nextflow-development skill includes a reference for the nf-core/atacseq pipeline, written for version 2.1.2. The official documentation for that version is at https://nf-co.re/atacseq/2.1.2/, and the code is at https://github.com/nf-core/atacseq.

The reference gives two steps for an upgrade. First, check the releases page at https://github.com/nf-core/atacseq/releases for breaking changes. Second, update the version in the commands, which name the release with `-r 2.1.2`:

```bash
nextflow run nf-core/atacseq -r 2.1.2 -profile test,docker --outdir test_atacseq
```